For a researcher who has only a few minutes at a time and prefers learning by doing, lesson length and format matter. Lessons that run no shorter than 2 minutes and no longer than 7, with the majority being exercises performed directly in Claude, make up the Claude Academy course named AI Fluency for Scientists (beta).